**Stored activity newer than `attested_at`**

In the Compliance API's Security posture daily check, the newest stored `attested`, `changed`, `renewed`, or `cleared` activity can be later than the `attested_at` of an attestation that is present. Look for a second activity from almost the same time. If there is one, the verdict is Expected (row 12), because such close changes can be stored in either order. If not, it is Look into (row 13): contact Anthropic support once. Row 14, equal times with `state` `in_force` but an unpaired `status`, gets the same single contact.